Without some monitoring of their own, a customer could miss a Safety Case while its 7-day response period runs. This applies on Claude Platform when the customer, rather than the company serving them, holds the Enterprise Frontier Safeguards bucket, because Anthropic sends that customer no notice. What closes the gap is a set of alerts for new files, which the customer configures on the bucket.